**Q: I'm new to this. What's inside the file that the litigation-legal plugin makes for each matter?**

That file is `matter.md`, written from a template in the `matter-workspace` skill of Anthropic's litigation-legal plugin. At the top sits a work-product header, which differs by role according to the plugin config. Below the title come four fields:

```markdown
**Slug:** [slug]
**Opened:** [YYYY-MM-DD]
**Status:** active
**Confidentiality:** [standard / heightened / clean-team]
```

Six sections follow: Parties, Matter type, Key facts, Matter-specific overrides, Related matters and Notes on confidentiality. Overrides are deviations from the practice-level playbook that apply to this matter and no other. The template's examples include "Governing law: must be English law, not Delaware."